Sam, a Windows administrator at a manufacturing firm, is about to tell his boss that the right model is answering through the company proxy. His evidence is this PowerShell test against the LLM gateway that will forward Claude Code's requests to the provider, run with his own URL and key:

```powershell
Invoke-RestMethod -Method Post -Uri "https://llm-gateway.example.com/v1/messages" `
  -Headers @{ "Authorization" = "Bearer <gateway-key>"; "anthropic-version" = "2023-06-01" } `
  -ContentType "application/json" `
  -Body '{"model": "claude-sonnet-4-6", "max_tokens": 1, "messages": [{"role": "user", "content": "."}]}'
```

A `200` with a `content` field means that the gateway reached the provider. It does not establish which model answered, because a prefix or catch-all rule can route the name to a different model. Sam checks the gateway's logs to see which model handled the request for `claude-sonnet-4-6`.